A telecom operator issues workload identities through Vault. An engineer connecting a network-diagnostics server to Claude wants the tunnel install to prove its identity with one of those tokens too.

The Anthropic Helm chart for Claude Platform MCP tunnels (research preview) supports supplying your own OIDC token. With programmatic access, the chart's setup component authenticates to the Tunnels API through Workload Identity Federation, and by default the chart projects a Kubernetes ServiceAccount token for it. A token from a different identity provider, such as SPIFFE, Vault or a cloud-SDK sidecar, takes two steps in `values.yaml`:

1. Mount the token with `setup.extraVolumes` and `setup.extraVolumeMounts`.
2. Point `api.wif.tokenFile` at the mount path.

The chart then sets `ANTHROPIC_IDENTITY_TOKEN_FILE` to that path, and the setup component reads the token from there.